A developer syncing plugin access rules into a configuration database for a telecom operator hits three snags. The records have no ID to use as a key, they do not say who made a change, and the plugin's timestamp stays put after an edit. All three are how the Plugins API for Claude Enterprise organizations works.

An installation setting (type `plugin_installation_setting`) states who can use an organization-owned plugin. It has no `id` of its own and is addressed by `(plugin_id, target)`, so use that pair as the database key. No actor is recorded on the setting. The actor appears on its `plugin_installation_preference_updated` activity event. Setting a value is recorded on the Activity Feed but does not alter the plugin's `updated_at`, so a sync that watches only that field misses these changes.